The Delegation-Diligence loop is the loop that students use for responsible design and decision making in the Teaching AI Fluency course on Claude Academy. Instructors taking the course learn to help students leverage it for that purpose. It is one of two loops in the course, and it sets the strategic direction within which the other one, Description-Discernment, supplies iterative interaction with AI.